The `curl` command, which sends raw HTTP requests, fits two situations on the Claude API. In the first, the developer specifically needs raw HTTP requests. In the second, the project is written in a language for which Anthropic provides no official SDK. Either way, the request is assembled by hand from a URL, headers and a JSON body:

```bash
curl https://api.anthropic.com/v1/messages \
  -H "Content-Type: application/json" \
  -H "x-api-key: $ANTHROPIC_API_KEY" \
  -H "anthropic-version: 2026-10-21" \
  -d '{"model":"claude-opus-5-6","max_tokens":16000,"messages":[{"role":"user","content":"Hello"}]}'
```